Logs from a library-catalog summarizer lump every refusal under "auth failed", which leaves the developer guessing. Some entries are `401` and some are `403`, all from the calls that look up or end a library's agreement to pay for its own Claude usage.

Under Linked billing (Claude Platform OAuth, a Beta Service), the status check (`GET /v1/user_profiles/{id}`) and the unlink endpoint (`POST /v1/user_profiles/{id}/unlink`) use these codes identically:

* **`401`:** The credential is absent or invalid, or its federation rule doesn't grant `workspace:developer`.
* **`403`:** The caller isn't the operator service account of the app named in `oauth_app_id`. A token of that account that's limited to one session gets `403` as well.

For a `401`, inspect the Workload Identity Federation access token and its rule's scope. For a `403`, confirm that the service account and the client ID in `oauth_app_id` belong to the same app.